# FAQ: installing packages in a `limited` Claude Managed Agents environment

Claude Managed Agents is in beta. These answers apply to cloud environments whose networking type is `limited`.

**My environment lists dependencies in `packages`. What else must I set?**
Set `allow_package_managers` to `true`. An environment whose `packages` setting (`Packages` in C# and Go) lists packages requires it.

**The agent installs what it needs during a session. Is the answer the same?**
It differs. Leave `allow_package_managers` at `false` and add only the registry hosts the agent needs to `allowed_hosts`.

**Why not turn the setting on for convenience?**
It opens more than registries. The package manager hosts cover all repositories and paths on `github.com`, `gitlab.com` and `bitbucket.org`, places where anyone can publish content and where sandbox code can upload files. The setting is `allowPackageManagers` in Java and PHP and `AllowPackageManagers` in C# and Go.

**Can I allow a registry for downloads only?**
The environment cannot express that. It decides by host and ignores the operation, so package publishing and `git push` to an allowed host go through.

**My sandbox holds no publishing token. Am I safe from uploads?**
Not on that ground alone. The sandbox can use any credential that appears in a command, even one that somebody hid in text the agent reads.

**What limits the commands themselves?**
When the agent keeps the `bash` tool, set that tool's permission policy (`permission_policy`) as well as the network limits.

**Will web fetch be able to read those code hosts once the setting is on?**
Not because of this setting. Enabling `allow_package_managers`, or `allow_mcp_servers`, adds no hosts for web search and web fetch.